The Tone-by-Context Matrix is a table in the guideline template of the Brand Voice plugin, made by Tribe AI for Claude Cowork. It rests on the principle "Voice is constant. Tone flexes by context." Three dimensions adjust from row to row: formality, energy and technical depth. Its eight rows are cold outreach, discovery calls, demo / presentation, enterprise proposal, follow-up email, social media, customer success and internal comms.